**Q: The preview deploy in riv2025-long-horizon-coding-agent-demo finds the build output wherever the generated app puts it, doesn't it?**

It does not. In Anthropic's archived re:Invent 2025 coding agent demo, the deploy-preview workflow runs on pushes to the `agent-runtime` branch, builds the generated app and deploys it to CloudFront. To locate the build output, it searches the workspace subdirectories for a directory named `dist/`. If the generated app writes its build to a different output directory, the workflow can't find it. The fix is to update the find pattern in `.github/workflows/deploy-preview.yml`. Workflow files are picked up from `main` by GitHub Actions, so this edit needs no Docker image rebuild or CDK deploy.